Claude Managed Agents sets the thinking configuration for its agents, meaning the settings that govern whether and how Claude thinks before it responds. An agent therefore has no `thinking` field. Developers who know that field from `messages/create` in the Claude API, where it takes a `type` such as `"adaptive"` or `"disabled"`, will find no counterpart on the agent. The platform picks adaptive thinking, in which Claude determines how much to think, apart from Claude 4.5 models, which get extended thinking on a fixed token budget.